A startup's technical founder sees an agent flag buffer overflows in her C tool and wants to know how worried to be. The code alone may not settle that. In the sample run of the Claude Cookbook vulnerability detection agent (April 22, 2026, Python Claude Agent SDK), `claude-opus-4-7` drafted a threat model for the demo program `canary.c`, which opens the file path given in `argv[1]`. The draft noted that modeling from source code alone can enumerate bug classes and entry points, but cannot tell who supplies `argv[1]` in production. That answer determines whether the bugs are local problems or primitives for remote code execution.

The recipe therefore follows the code-only bootstrap turn with an interview turn. The founder would state how her tool is deployed, which inputs an attacker controls, and the blast radius, and the agent would update likelihood and impact in `THREAT_MODEL.md`.